# Decision guide: which Zoom web SDK and which view

Two choices come before any code is written for video on a web page with Zoom. This guide uses the rules of the `zoom-meeting-sdk-web` skill, part of the partner-built Zoom plugin for Claude.

**First choice: a real Zoom meeting, or some other video session?**

| What is being built | Route |
|---|---|
| Custom UI for a real Zoom meeting | Meeting SDK Component View |
| Custom UI for a non-meeting video session product | Video SDK Web |

The skill treats this as a hard routing rule. A request for a custom video user interface for a Zoom meeting in a web app goes to Component View, and Video SDK applies only when the user is explicitly building a non-meeting session product.

**Second choice: which view of the Meeting SDK for Web?** Client View is full-page and presents the familiar Zoom UI. Component View can be embedded and has a Promise-based API. For a custom meeting UI, the skill says to prefer Component View first.

**What the Meeting SDK route requires.** Have ready a Zoom app with Meeting SDK credentials from the Zoom Marketplace, the SDK Key (Client ID) and Secret, a modern browser (Chrome, Firefox, Safari or Edge), and a backend auth endpoint for generating signatures, a topic handled by the `zoom-oauth` skill.

**What commonly goes wrong.** Picking Video SDK by mistake heads the skill's list of failure points. The others are a missing backend signature endpoint, the wrong password field, unmet OBF/ZAK requirements for meetings outside the app account, and missing SharedArrayBuffer headers when higher-end meeting features are expected.